**Data that can't be fetched twice**

Omar's agent on the Claude API pulls quotes from a freight service whose responses vanish after a few minutes, and it also reads spreadsheets that customers upload once. Context is filling up, and he is considering dropping old tool output.

For tool results that aren't easily re-fetchable, such as ephemeral APIs or uploads, compaction is the better first choice than tool-result clearing. Clearing removes old results and is lossless only as long as the tool can be called again. An expired quote cannot be recovered that way. Compaction instead replaces earlier conversation with a summary, so the content of those results can carry forward in condensed form.

The thing to watch is summary fidelity on those specific results. Omar should read the summaries and confirm that the quotes and upload details survived, because the summarizer prompt determines what is kept.